**Who started Circleback, and what made them want to build it?**

Kevin Jacyna and Ali Haghani founded Circleback, the meeting intelligence platform built on Claude. Before starting the company, both had watched critical information fail to be captured as effectively as it could be. In Anthropic's case study on Circleback, Jacyna described his own experience: "As a software engineer, I'd call someone who understood a problem, get the context I needed, but then lose critical details after we hung up." He added that at the same time, "critical information was constantly disappearing into Slack threads across the organization." His account names two kinds of loss: details that vanished once a call ended, and information buried in Slack.